`MONGO_URI` is the variable that stores the MongoDB Atlas cluster's URI, its connection string, in the March 2024 Claude Cookbook RAG tutorial for Claude and MongoDB. The URI is the only cluster connection detail that the tutorial requires. It goes into Google Colab Secrets under that name, or into a `.env` file or equivalent. The Python notebook reads it from Colab like this:

```python
mongo_uri = userdata.get("MONGO_URI")
if not mongo_uri:
    print("MONGO_URI not set in environment variables")
```